How can a reader of Anthropic Go SDK type definitions spot a response property that may come back as `null`? The Go type gives no hint, because it remains an ordinary value, such as a `string` that becomes `""` on `null`. The struct tag does: it includes `api:"nullable"`. At run time, the property's `respjson.Field` inside the `JSON` struct (which carries the tag `json:"-"`) reports what was received.

```go
// Field declaration in an illustrative struct:
//   Name string `json:"name" api:"nullable"`

// After decoding {"name": null}
res.Name              // ""
res.JSON.Name.Valid() // false
```